Balyasny Asset Management (BAM) is a global, multi-strategy investment firm. It manages roughly $38 billion in assets and supports a team of roughly 2,000 investment professionals and staff. On September 17, 2026, Anthropic published an interview with the firm's Chief AI Officer, Charlie Flanagan, in which he described how BAM evaluates and governs the model Claude Fable 5.